One request per second and 60 requests per minute (RPM) are the same average rate, and the Claude API might enforce a 60 RPM limit in the per-second form. Consider a batch script that launches 30 calls at once: it is using half the minute's number, yet it packs them into a much shorter interval. Such a burst can go over the limit and trigger rate limit errors.